**Does clicking Accept terms for Enterprise Frontier Safeguards affect only the workspace I'm setting up?**

It reaches further than one workspace. When you accept the terms for Enterprise Frontier Safeguards (EFS, in beta) during setup on Claude Platform on AWS, the Compliance API switches on for your whole organization and begins recording activity. The same happens for every other eligible organization linked to your profile in the Verification Portal at portal.anthropic.com. Timing doesn't fully shield later additions either: if an organization is linked to that profile after you've accepted, it can also get the Compliance API. Before accepting, find out which organizations are linked to your Verification Portal profile.